A sync script at a manufacturing company logs only "HTTP 400" when it fails, and Gareth, the on-call engineer, cannot tell one cause from another. The script fetches role permissions through the Claude API's List RBAC Role Permissions endpoint, `GET /v1/organizations/rbac_roles/{rbac_role_id}/permissions`.

The status alone is ambiguous, because two of the endpoint's specific errors share it. The distinguishing value is `error.details.error_code` in the response body:

- `organization_type_not_supported`, HTTP status 400
- `parent_organization_required`, HTTP status 400
- `rbac_role_not_found`, HTTP status 404, meaning that no RBAC Role with this ID was found

Gareth changes the script to log `error.details.error_code` beside the status, and to recheck the `rbac_role_id` in the path on `rbac_role_not_found`. He keeps a fallback branch, since any method can also return the general HTTP errors. The RBAC Roles API is available to Claude Enterprise organizations only.